**The `Authorization` header on List RBAC Role Permissions**

`Authorization: Bearer $ANTHROPIC_API_KEY` is the header that authenticates the example request for the Claude API's List RBAC Role Permissions endpoint. It sends the API key as a bearer token, meaning the key follows the word `Bearer` in the header value:

```bash
curl https://api.anthropic.com/v1/organizations/rbac_roles/$RBAC_ROLE_ID/permissions \
    -H 'anthropic-version: 2026-10-21' \
    -H "Authorization: Bearer $ANTHROPIC_API_KEY"
```

The endpoint lists the permissions an RBAC (role-based access control) Role grants, and its API is open to Claude Enterprise organizations only.